Among the Claude API's four authentication methods, the Developer API key has the widest possible workspace reach: it can reach one workspace in your organization or several. The other three methods are narrower. CLI sign-in is scoped to one workspace as you, Workload Identity Federation is scoped to one workspace as a service account (a named identity that isn't a person), and App Attest reaches Messages and token counting in one workspace.